`renderVideo()` is a deprecated method in the Zoom Video SDK for Web, according to the video-sdk/web skill of the partner-built Zoom plugin for Claude. Under the quick-reference heading "renderVideo() doesn't work", the skill tells developers to use `attachVideo()` instead and points to its Video Rendering page, `examples/video-rendering.md`. The plugin is published in the anthropics/knowledge-work-plugins repository on GitHub.